A solutions architect at a brokerage has ten minutes to sketch for her manager how DXC Technology's AI offering for insurers is organized. Anthropic's case study on DXC describes Assure, DXC's orchestration platform, as four layers, with Claude running in each. Document intelligence reads and structures whatever comes in. Workflow orchestration moves decisions to the right people. Smart apps are purpose-built agents that each do a single job, such as first notice of loss when an accident is reported. The fourth layer is compliance, which the case study says is built for an industry spanning more than 200 countries and territories. Her sketch can list them in that order: document intelligence, workflow orchestration, smart apps, compliance.